**Earlier work that a DPA review should take into account**

A triage may already have given a processing activity a risk rating and conditions, a privacy impact assessment may have flagged mitigations that the contract has to implement, and the same counterparty's Data Processing Agreement may have been reviewed before. To catch all three, Claude is told to look for `use-case-triage`, `pia-generation` and previous `dpa-review` outputs in the outputs folder named under `## Outputs` in the plugin's CLAUDE.md. Triage findings are to be honored or explicitly departed from. This pre-review scan is a step in the `dpa-review` skill of Anthropic's privacy-legal plugin.